**Worked example: rescuing an enteroendocrine scRNA-seq project**

Skill 2, Risk Assessment and Assumption Analysis, is a reference in the scientific-problem-selection skill of Anthropic's bio-research plugin. It scores each assumption of a project from 1 (very likely) to 5 (very unlikely) and records how many months the assumption takes to test. One of its examples is a single-cell RNA-seq (scRNA-seq) study of enteroendocrine cells.

*Step 1: find the key risks.* The skill tells scientists to look for reasons they might be wrong and to set aside everything except the key risk points, however tempting the easy tasks are. Two assumptions stand out here:

| Assumption | Risk | Time to test |
|---|---|---|
| "New cell types can be validated experimentally" | 5 | 24 months |
| "Knockout will yield biologically relevant phenotype" | 5 | 30 months |

*Step 2: judge the profile.* Two risk-5 assumptions at 24+ months earn a red flag. The skill's general warning signs point the same way: a level-5 assumption more than 2 years out, more than 3 assumptions at level 4-5, or the riskiest assumptions sitting at the end of the timeline.

*Step 3: mitigate.* Three changes are applied. Studying known but poorly characterized cells, in place of new ones, brings the risk down from 5 to 3. Moving from intestine to liver cuts the validation timeline from 30 months to 18. Adding spatial transcriptomics creates an earlier validation checkpoint at 16 months.

The last two changes pull evidence forward in time, in line with the skill's "Early and Often" principle that go/no-go experiments, whose results decide whether to proceed, pivot or stop, should be designed at the earliest feasible moment.